**A conversation about Fable and Mythos in batch jobs**

Two engineers were planning a large asynchronous job on the Claude API's Message Batches API.

"Which Fable version costs least in a batch?" the newer one asked.

"Claude Fable 5.2," her colleague said. "It is $4 per MTok for input and $20 per MTok for output, where MTok means a million tokens. Claude Fable 5.1 and Claude Fable 5 are both $5 and $25."

"Do I halve those figures to get the batch discount?"

"No, those are already the batch rates. All usage through the Message Batches API is charged at 50 percent of standard API prices, and each model has its own batch input and batch output rate."

She pointed at the Mythos entries. "These look identical in price."

"They match version by version. Claude Mythos 5.2 is $4 and $20, while Mythos 5.1 and Mythos 5 are $5 and $25. The difference is access. Mythos models have limited availability, which means only organizations verified through one of Anthropic's verification programs can use them. The Cyber Verification Program is one example. You request access by applying to the program that covers your use case."

"So a listed price doesn't tell me that we can call the model."

"Right, and the retired label is the other case to watch. Claude Opus 4.1, Opus 4, Sonnet 4.5 and Sonnet 4 still have batch prices listed but are marked retired. They may still be available on other cloud platforms."